Every Monday, a wedding florist reads a fresh batch of drafted emails to venues, and every Monday she deletes the same phrase, "just following up," from several of them. By the third week she is wondering whether it would be quicker to write them herself.

Her frustration is a failure that the outreach-composer skill in Anthropic's small-business plugin lists among its gotchas under the name "making the same correction twice." An owner who has to strike a phrase like "just following up" out of every batch concludes that the skill is not learning and goes back to writing by hand. The skill's remedy is for Claude to record the correction, not only make it: apply the edit, write it into the shared voice profile that it reads to sound like the owner, and tell the owner it has done so.